Tool output in Claude Managed Agents (beta) has a size threshold of 100,000 characters, which is about 25,000 tokens. Output above that size is written automatically to a file in the sandbox, the filesystem that the agent's file tools work in. The model is then given a truncated preview together with the path of the file, and it can read the full content from that path.